**Adding or removing one version of a skill in Rust**

Giving a skill another version goes through `POST /v1/skills/{skill_id}/versions` and yields a `SkillVersion`. Fetching a specific version (`GET /v1/skills/{skill_id}/versions/{version}`) yields the same type, deleting it (`DELETE` on that path) yields `DeletedSkillVersion`, and `GET /v1/skills/{skill_id}/versions` yields `Page<SkillVersion>`. The Anthropic Rust SDK places these calls one level below skills, on `client.skills().versions()`.

```rust
client.skills().versions().create(p).await   // p: VersionCreateParams
client.skills().versions().retrieve(p).await // p: VersionRetrieveParams
client.skills().versions().delete(p).await   // p: VersionDeleteParams
client.skills().versions().list(p).await     // p: VersionListParams
```